The team behind a recipe-import service has written its own scheduler, which picks up agent sessions and decides where each one runs. The code that runs a session still needs a way to authenticate, and the developer is unsure where that credential comes from.

For self-hosted Claude Managed Agents (beta), work claimed through an SDK poller carries it. The pollers are `work.poller()` in Python, `new WorkPoller()` in TypeScript and `environments.NewWorkPoller()` in Go. On each claimed work item, the `secret` field (`Secret` in Go) holds the credential that Anthropic issued for that session, when there is one.

There are two ways to deliver it to the worker, the process that runs the session:

* Set `ANTHROPIC_WORK_SECRET` in the sandbox's environment.
* Pass it as an argument: `work_secret` to `handle_item()` in Python, `workSecret` to `handleItem()` in TypeScript, or `WorkSecret` to `HandleItem()` in Go.